The Common Room signals guide (signals-guide.md, a reference file in the Common Room plugin's account-research skill) lists two 1st-party product signals that point toward expansion. A rising number of active seats is read as expansion within the account and as an opportunity for outreach. Feature adoption, meaning that new features are being used, is read as product engagement deepening, which the guide calls good for an expansion conversation.